Approval from Anthropic is followed by a separate enrollment step for a company that wants to offer Enterprise Frontier Safeguards (EFS) to its end customers on Amazon Bedrock. The company opts its AWS account in to the platform program in `us-east-1`, using `aws bedrock put-trusted-access-program-account-enrollment` from the AWS CLI:

```bash
aws bedrock put-trusted-access-program-account-enrollment \
  --program-identifier anthropic-efs-platform \
  --opt-in enabled \
  --region us-east-1
```